**Apart from list length, which ceilings apply to repository access in a Claude Tag Bundle?**

Three, and each is checked only on repository updates that add an entry:

| Limit | Value |
| --- | --- |
| GitHub organizations and personal accounts where the Bundle holds access | 32 |
| Individually named write-access repositories in one organization or account | 5,000 |
| Read-only repositories in one organization or account | 5,000 |

Exceeding one returns `400` with `repository_limit_exceeded`. Counting what Get Bundle Repositories returns can understate your usage, since these limits include access that the lists don't show, such as access to a personal account's repositories or a disconnected GitHub organization. The limits apply to the beta Claude Tag API for Claude Enterprise organizations.